A novelist paces his quiet study while working out a plot problem. He thinks slowly, trails off mid-sentence, and doesn't want to touch his phone every time he speaks. He worries that Claude will jump in whenever he hesitates.

Claude's voice mode offers two ways of talking, and the default one, hands-free mode, suits him. Claude listens continuously and responds when he finishes a thought, so he only has to start talking. It is designed to handle natural pauses without cutting him off, which lets him speak at his own pace. If Claude does interrupt, he simply starts speaking again, and Claude will stop and listen.

Hands-free mode works best in quiet environments like his study. In a noisy place, the other option, push-to-talk mode, is more reliable.